Priya runs IT for a logistics firm. A colleague has pasted her a string beginning with `rbac_group_` and asked what that group is and which roles it carries. She has the identifier and nothing else.

The Claude API has an endpoint for this lookup, Get Compliance Group, at `GET /v1/compliance/groups/{group_id}`. It returns the details of one group, selected by its ID. Priya puts the identifier in the path and sends a GET request:

```bash
curl https://api.anthropic.com/v1/compliance/groups/$GROUP_ID \
    -H 'anthropic-version: 2026-10-21' \
    -H "Authorization: Bearer $ANTHROPIC_COMPLIANCE_API_KEY"
```

A 200 response is a JSON object giving the group's name, description, assigned role IDs, how it was created, and its creation and last-updated timestamps. That covers both of her colleague's questions in a single call.